The Delete project endpoint of Anthropic's Compliance API can be called with curl as follows:

```bash
curl https://api.anthropic.com/v1/compliance/apps/projects/$PROJECT_ID \
    -X DELETE \
    -H 'anthropic-version: 2026-10-21' \
    -H "Authorization: Bearer $ANTHROPIC_COMPLIANCE_API_KEY"
```

`$PROJECT_ID` stands for the ID of the Claude project, `-X DELETE` sets the method, and the `Authorization` header passes the compliance API key as a Bearer token. The call hard-deletes the project and its associated data, and it returns a 409 if the project has attached chats.